**Do I have to turn away customers who aren't eligible for EFS or ZDR?**

*We run a promptable Claude assistant, so users ask for anything and get open-ended answers. My understanding is that customers who don't qualify for Enterprise Frontier Safeguards are locked out entirely.*

They aren't locked out. The eligibility rule governs who can be served with Enterprise Frontier Safeguards (EFS) or, on certain models, zero data retention (ZDR). In a promptable offering, each end customer (one of your own customers) must be eligible when you first serve them with EFS, and ZDR works the same way.

End customers who aren't eligible can still use your offering under standard data retention and human review. Anthropic's Covered models article describes that arrangement: https://support.claude.com/en/articles/15425695-covered-models.